To understand what a blockchain transaction actually did, a Claude Code user with the TRES Finance plugin can start from the transaction hash and get back a plain-language account of the events together with a flow diagram, an animated SVG, covering every asset movement. This pairing of diagram and explanation is produced by the plugin's `tres-tx-story` skill.